Olu edited the extra instructions of his code review agent, went back to yesterday's conversation, and found Claude still working from the old wording. He redeployed twice, suspecting a stale build.

This is the default behavior of the Claude Agent SDK. Claude Code records the system prompt on a session's first request and reuses that record until the session is compacted. A different `append` text (instructions added after the `claude_code` preset) or a different custom prompt, passed when returning with `resume` or `continue`, isn't seen by Claude on the next turn. Olu's new text takes effect after that compaction, or in a new session.

Default recording requires Claude Code v2.1.265 or later. Before v2.1.268, sessions that don't fetch feature flags rebuilt the prompt on every request. In bare mode outside of cloud sessions, recording is off unless `snapshot: true` is set.